Someone troubleshooting Telnyx messaging, phone numbers, voice events or AI Assistants may need to compare sample configurations or make sense of delivery, routing and indexing results. Ten offline guides for this work come in a single plugin in the Claude marketplace on claude.com. That plugin is called Telnyx AI, and its listing names included items such as assistant-diff, embedding-status and telnyx-messaging.